**`enableFileCheckpointing` or `rewindFiles()` isn't available**

`enableFileCheckpointing` is the TypeScript option that turns on file checkpointing in the Claude Agent SDK, and `rewindFiles()` is the method that restores files to a checkpoint. If either one isn't available, the installed SDK may be an older version. Update to the latest release with the command for your language.

Python:

```bash
pip install --upgrade claude-agent-sdk
```

TypeScript:

```bash
npm install @anthropic-ai/claude-agent-sdk@latest
```